**Where should model-switching logic live for an app that calls Claude through InvokeModel? We want a second model to take over when needed, and I'd prefer a request setting over extra code.**

It has to live in your application. The request setting you have in mind is server-side fallback, controlled by the `fallbacks` parameter, and Amazon Bedrock's `bedrock-runtime` endpoint doesn't support it. That endpoint is the one behind both the InvokeModel and Converse APIs. The replacement is the client-side fallback pattern, in which your own code handles the switch between models. Leave `fallbacks` out of the requests you send to this endpoint, and plan for the fallback as part of your client's implementation.